A health check on a stored MCP sign-in came back bad, and Sasha, a support engineer at a ticketing company, has to tell her team two things: where the check broke, and what the remote server actually sent back.

Credential validation for Managed Agents vaults in the beta Claude API has a type for each question. A validation probe is the check run against a credential. `BetaManagedAgentsMCPProbe` describes the failing step of an MCP validation probe, which answers where things broke. `BetaManagedAgentsRefreshHTTPResponse` is an HTTP response captured during a credential validation probe, which shows what came back over the wire.

In her write-up, Sasha takes the failing step from `BetaManagedAgentsMCPProbe` and takes any captured HTTP response from `BetaManagedAgentsRefreshHTTPResponse`.